**How to set up the Medidata connector in Claude and Claude Code**

The Medidata connector links Claude to data on the Medidata clinical trial platform. The setup steps depend on who is doing them.

**Organization Owners on Claude Team and Enterprise plans**

1. Open Admin settings > Connectors.
2. Click "Browse connectors".
3. Click "Medidata".
4. Click "Add to your team".

**Individual Claude users**

1. Open Settings > Connectors.
2. Find "Medidata".
3. Click "Connect".
4. Follow the authentication instructions.

The two paths start in different menus. An Owner works in Admin settings and finishes with "Add to your team", whereas an individual works in Settings and clicks "Connect".

**Claude Code users**

Claude Code uses the connector that has been connected in Claude, so the steps above come first.

1. Connect Medidata in Claude.
2. Sign in to Claude Code with the same Claude account. To switch accounts, run:

```
/login
```

3. Restart Claude Code.
4. Check the result by running:

```
/mcp
```

The Medidata connector should appear in the claude.ai section of the list. When it isn't shown, select "Show unused connectors" at the end of that section.

What a user can then do depends on their Medidata access. All Medidata platform users can use Platform Help, the service that answers questions from Medidata's product documentation. Site Ranking, the service that ranks trial sites by predicted enrollment rate, is limited to subscribed customers of Medidata's Intelligent Trials/Study Feasibility application, and their subscription access must match any queries.